# Porting notes: moving Managed Agents memory store code between SDKs

Code written for one Claude SDK rarely copies into another unchanged, because method and field names follow each language's casing. These notes cover memory stores, the beta Claude Managed Agents feature that lets an agent carry information across sessions.

**The surface to port.** A store supports `create`, `retrieve`, `update`, `list`, `archive` and `delete`. Its version history, the immutable snapshots written on every memory change, has separate `memory_versions` calls for `list`, `retrieve` and `redact`.

**Deleting a store.** `DELETE /v1/memory_stores/{memory_store_id}` permanently removes the store with its memories and versions.

| SDK | Call |
| --- | --- |
| Python, Ruby | `client.beta.memory_stores.delete()` |
| TypeScript | `client.beta.memoryStores.delete()` |
| Go, C# | `client.Beta.MemoryStores.Delete()` |
| Java | `client.beta().memoryStores().delete()` |
| PHP | `$client->beta->memoryStores->delete()` |
| Rust | `client.beta().memory_stores().delete()` |
| CLI | `ant beta:memory-stores delete` |

**Listing stores.** Archived stores stay out of the results unless a flag is `true`. The flag is `include_archived`, spelled `includeArchived` in Java and PHP and `IncludeArchived` in C# and Go. A port that drops the flag lists only unarchived stores.

**Reading an old version.** Retrieving a single version returns the fields of the list response, such as `id` and `operation`, plus the full body. That body is `content`, or `Content` in C# and Go.

**Creating a memory.** Go uses a different verb: `client.Beta.MemoryStores.Memories.New()` corresponds to `client.beta.memory_stores.memories.create()` in Python and Ruby and to `client.beta.memoryStores.memories.create()` in TypeScript. Carry the error handling over too, because this call fails once the store holds 10,000 memories, even though existing memories remain readable and editable.

**Beta headers.** Code that sets headers explicitly sends `agent-memory-2026-07-22` on memory store calls, and adding `managed-agents-2026-04-01` alongside it returns a 400 error. Amazon Bedrock is the exception: memory store requests there use `managed-agents-2026-04-01` only.